Some financial plans contain complex variables that depend on one another, such as tax brackets, withdrawal order and Social Security timing. For an analysis like that with Claude Opus 5.5, a user has the option of opening the model menu in Claude and turning up the effort level. The adjustment is suggested for these interdependent cases and is not mandatory.